The outside-counsel briefing template in the international-expansion skill of Anthropic's employment-legal plugin opens by describing the planned expansion. It states the number of hires, the country, the start date, the roles and the target headcount over 12 months. It also gives the preferred structure as EOR (employer of record), entity or undecided, subject to outside counsel's advice and tax counsel. The template then asks counsel to "answer as questions with cites to primary law, not as a reference table," so that the company can track changes over time.